The copy of an error result on the primary thread's stream tells a Claude Managed Agents (beta) client that a subagent's waiting call is finished. In a session with async tools, this copy appears when the server closes the call or the developer denies it. It can come before the call's own event, so the client shouldn't start a call that already has a result. The copy isn't guaranteed: if the subagent's thread is archived, its call might get none.